Generating seating charts for a stadium concert takes a ticketing platform several minutes. As a stopgap, the team returns the word "pending" as the tool's output, in both its TypeScript organizer chat and its Ruby box-office bot.

The Claude Messages API has a field for this state. With async tools, the first `tool_result` for the call has `status` set to `"running"`, Claude keeps working, and a second `tool_result` for the same call delivers the chart. The tool's definition stays as it is, though the wait tool must be declared in `tools`.

TypeScript and Ruby both use the plain string. In TypeScript the block is an `Anthropic.ToolResultBlockParam`:

```typescript
const first: Anthropic.ToolResultBlockParam = {
  type: "tool_result",
  tool_use_id: callId,
  content: "Started the seating chart. It is still running.",
  status: "running",
};
```

In Ruby the block gets `status: "running"` too. Don't set `is_error` on a block that has `status`.